Priya runs a small team wiki and is writing a server so that an AI client can look up meeting notes. She started sketching every lookup as an action, then noticed that none of them changes anything. The client only needs to read.

In the Model Context Protocol (MCP), this job belongs to resources. A resource in an MCP server exposes data to clients, much as a GET request handler does in a typical HTTP server. Resources suit cases where information has to be fetched rather than an action performed.

For Priya, the test is simple: if the client is asking "give me this data", she defines a resource. In the MCP Python SDK she does so with the `@mcp.resource()` decorator, giving each resource a URI such as `docs://documents` that clients use as its address.